Before moving off the deprecated `claude-mythos-preview` model on the Claude API, a team should check whether its organization is verified. The preview's successor is limited to verified organizations, and that successor is what the phrase "mythos preview" now resolves to. Without verification, the model to use instead is Claude Fable 5.2, ID `claude-fable-5-2`. With verification, the team can call the successor itself, Claude Mythos 5.2, under the ID `claude-mythos-5-2`.